**Worked example: four Kubernetes servers on 0.17.0 bypass the pooler before upgrading self-hosted Claude Managed Agents**

A platform team runs four servers on release 0.17.0 and plans to move to 0.20.0. All database traffic, including the migration, passes through PgBouncer in transaction mode. The team must leave that mode before upgrading and chooses a direct connection over PgBouncer's session mode. Because requests can fail while the switch happens, they schedule it for a quiet time.

**Sizing.** On Kubernetes, the database and any pool must allow 58 connections for each server, so the team raises the limit to 4 × 58 = 232 first. Four servers on Docker Compose would have needed 4 × 29 = 116.

**Editing files.** They point `database.url` at the database itself. Most upgrade preparation touches only the new release's files, but this change goes into the files of both releases, so that a rollback also connects directly. They then apply it only to 0.17.0, the release that's running.

**The migration.** In upgrades from 0.17.0 or earlier, a migration that connects through a pooler in transaction mode makes the migration or the server fail. The team gives it a direct connection in `migrate.database.url` in the new release's server values file. The Docker Compose counterpart of that setting is `store.migrate_database_url`.

**Checking.** Once every restart has finished, an engineer starts a session and sees it work, which clears the upgrade to proceed.

**Later.** After the team is sure that it'll keep 0.20.0, it may send server traffic through transaction mode again, provided that PgBouncer is 1.26 or later.